**Q: Can I use Claude in Chrome on a free account? And is it only a sidebar thing?**

Claude in Chrome is available on the paid plans, which are Pro, Max, Ultra, Team, and Enterprise, so you need one of those subscriptions to use it.

It isn't limited to the sidebar. The extension can be used in three places: the Chrome side panel, Claude Cowork, and Claude Code.

Enterprise plans have one extra condition. The side panel runs as a Claude Cowork session, and on Enterprise that requires an owner to enable Claude in Chrome and Cowork in the cloud. Until the owner does that, the side panel uses the classic experience.